**Subagents in Claude Code**

A subagent in Claude Code is an isolated assistant that takes on a task delegated from the main conversation. Every subagent gets a context window of its own, meaning a separate space for the material it works with, and carries out the task there. When the work is finished, the subagent hands back a focused summary to the main conversation.